**Why did my session spend more than its budget?**

*I assumed a session budget in Claude Managed Agents was a hard stop, yet one session finished slightly over. Is that a bug? And how does this work for deployments?*

That is expected behavior. A session budget in Claude Managed Agents (beta) caps spend measured at public list prices. Once the cap is reached, the session pauses, and so does each of its threads. Requests already in progress can still complete, however, and their tool calls still run, so total spend can end up above the cap.

A deployment budget is the same kind of cap, applied to each session that the deployment starts. Every one of those sessions pauses at its cap in the same way and can overshoot for the same reason.